A Claude Enterprise user in more than one group raises two separate questions. The first is which group's shared monthly pool pays for their requests, and pooled budget priority, part of the pooled group budgets beta, answers that and nothing more. The second is which group's per-person cap, the member monthly limit, governs the user. An admin settles that one under Spending defaults, with the setting named Member limit from groups.